The Analytics API, queried by group, gives an admin a group-by-group view of Claude Enterprise adoption. The spend CSV offers a second route to the same kind of view when it is joined to the organization's group mapping. Either breakdown supports readings such as active members by group, which shows whether adoption is spread across groups or concentrated in one.